The `tres-import-contacts` skill in the TRES Finance plugin for Claude Code passes addresses to the `setCustomAccountName` mutation in their original case, without normalizing, because the mutation accepts addresses as-is. Special characters in contact names also pass through unchanged, since TRES handles unicode in labels. Comma-separated tags are treated differently, with extra spaces trimmed from each one:

```
" Exchange , Custodian "  →  ["Exchange", "Custodian"]
```